**Which attribute holds the text fragment?**

*Coming from the Messages API, I expected `content_block_delta`. On a Claude Managed Agents thread stream in Python, where's the partial text, and where's the finished text?*

Managed Agents event deltas (beta) intentionally use a different wire format. The event type is `event_delta`, the delta type is `content_delta`, and the fragment sits at `event.delta.content.text`. The finished text comes later, in the content blocks of the buffered `agent.message`. With the thread stream opened using `event_deltas=["agent.message"]`:

```python
for event in stream:
    match event.type:
        case "event_delta":
            print(event.delta.content.text, end="")
        case "agent.message":
            print()
            for block in event.content:
                if block.type == "text":
                    print(block.text, end="")
            print()
        case "session.thread_status_idle":
            break
```

Passing `end=""` keeps the fragments running together. Treat `agent.message` as authoritative, since the server might shed deltas under load and leave the preview incomplete.